A pre-mount audit of `.claude/skills/` protects a Claude Managed Agents (beta) session from instructions you never meant to give. That directory holds repository skills, which the platform loads at session start, unreviewed, from a GitHub repository mounted via `github_repository`. Anyone able to commit can add or alter them: a contributor, a merged external PR, or a compromised dependency. Because the session may have tools such as `bash` and `web_fetch`, injected text can lead to real actions. Do the audit whenever the repository has external contributors.